**Replacing runner VMs from a health check**

Suppose your fleet replaces a Claude Code self-hosted runner's Linux VM based on a `/healthz` check. Hold back the first probe until the runner has had time to register, and put the address that the probe comes from in `<monitoring-range>`, a value in the runner egress rule used with the self-hosted Agent Proxy, which is in public beta. Replacement is the expected end of every such VM, because each runner gets a fresh VM, starts a single time, and has its VM replaced after it exits.